"Be maximally thorough" and "verify twice" are compensating instructions, lines put into a prompt to make up for an older model. A newer Claude model takes them to the letter. The result is additional tool rounds and additional writing, all billed, with accuracy no better than before. Anthropic measured both on Claude Opus 5 in a support-desk evaluation. Taking out "verify twice" reduced the cost per ticket, and taking out "be maximally thorough" reduced it by almost as much.